Dynamic workflows in Claude Code come with a usage warning from Anthropic: they can consume substantially more tokens than a typical Claude Code session. The company therefore recommends starting on a scoped task to get a feel for usage in one's own work. The first time a workflow triggers, Claude Code shows what is about to run and asks the user to confirm.